A choir app stores lyric sheets as text files, and directors ask Claude to change a word in one verse. The chorus repeats four times, and the developer assumed that the Claude API would work out which copy was meant.

The edits arrive through the text editor tool, named `str_replace_based_edit_tool` (type `text_editor_20250728` for Claude 4 and later models). It is a client-side tool: Claude sends a command, and the app carries it out. The `str_replace` command gives `old_str`, the text to replace, and `new_str`, its replacement. `old_str` has to match the file exactly. Confirming that it matches exactly one location is the app's job, and any other count calls for an error message:

```python
count = content.count(old_text)
if count == 0:
    return "Error: No match found"
elif count > 1:
    return f"Error: Found {count} matches"
```

Only a single match should lead to a write.